"It failed sometime around lunch" is all that the developer of a bike-rental app's support bot can tell Anthropic support. She has screenshots and timestamps but nothing that singles out the call.

The Claude API already labels each call. Every response carries a unique identifier in its `request-id` header, with a value like `req_018EeWyXxfu5pfWkrYcMdjWG`. When the response is an error, the same identifier also shows up in the body, in the `request_id` field, so a saved error body contains it.

Including this ID when contacting support about a specific request helps get the issue resolved quickly. She changes the bot to log the `request-id` value for every call, and her next ticket quotes the ID of the failing request.